Everyone at a furniture manufacturer now has the parts-catalog plugin locked in place, except the earliest testers, for whom it is still optional. The developer expected the company-wide mandate to beat the older trial setting.

In the Claude Enterprise Plugins API, a group's installation setting replaces the organization-wide value for that group's members. It does not add to it, and it applies even when it is weaker. With the organization-wide value at `required` (installed, not removable) and the Pilot group holding `available` (installable on request), Pilot members get `available`.

Ending a pilot of an organization-owned plugin therefore takes two calls, in this order: set the organization-wide value, then remove the group's setting.

```
POST   /v1/organizations/plugins/{plugin_id}/installation_settings/{target}
DELETE /v1/organizations/plugins/{plugin_id}/installation_settings/{target}
```

Members who then belong to no group holding a setting for the plugin get the organization-wide `required`.